Step 4 of the board-minutes skill ("Draft the minutes"), in the corporate-legal plugin of Anthropic's claude-for-legal repository, tells Claude to use the house format stored in this file:

```
~/.claude/plugins/config/claude-for-legal/corporate-legal/CLAUDE.md
```

Claude is told not to default to a generic format. The user's seed minutes, the minutes from which the house format was learned, serve as the template. Claude is to replicate their structure, their header, their resolution language and their level of discussion detail.